**Policy situations the gateway flags when it boots**

Ahead of a November 10 change to Claude Desktop, gateway policies lacking `desktopHome` began to be flagged if they depend on `chatSessionRetentionDays` or on `coworkTabEnabled: false`. Also flagged is a case of overlap between policies: a custom model id named in one policy is allowed by a different policy's `availableModels` too. Both checks take the form of warnings at start-up of the Claude apps gateway, and both came with Claude Code 2.1.319.